**Q: Why are some settings blank when I fetch a single Slack channel from the Claude Tag API? I passed the ID and nothing else.**

You're seeing stored values only. Get Slack Channel, in the beta Claude Tag API for Claude Enterprise organizations, takes the channel's `slch_` ID, which you get by filtering List Slack Channels with Slack's IDs. When the request omits `include_inherited`, the response holds just what is stored on that channel, and any setting that the channel inherits appears as `null` in the JSON. The parameter is `includeInherited` in Java and PHP, and `IncludeInherited` in C# and Go.

This matters most for the on/off question. To learn whether Claude is on in a channel, read what applies in the channel, not the stored values, since that setting can be inherited.